Ending a login in Claude Code depends on what kind of server it is. A Model Context Protocol (MCP) server you signed in to with OAuth is signed out from the `/mcp` menu with **Clear authentication**. For a claude.ai connector, signing out means disconnecting it on the claude.ai site. The address for doing that is claude.ai/customize/connectors.